A scheduling product for veterinary clinics runs a small script that copies its Claude organization's events into a usage database. Each run asks for everything from the end of the last run up to the current second. No errors appear, yet a few events never arrive.

The script is window polling the Compliance API Activity Feed: it requests a time range bounded by `created_at.gte` and `created_at.lt`. Activities become queryable within 1 minute of occurring, and that minute is the documented indexing lag rather than a soft recommendation. An activity indexed late misses its window, and once `created_at.gte` moves past it, no later window returns it. The loss is silent and permanent.

The fix is to set `created_at.lt` at least 1 minute in the past. A run starting at 08:01:00Z can close its window at `2026-04-20T08:00:00Z`. Security posture activities can take longer than 1 minute to become queryable.